Whoever is allowed to answer a Safety Case on Claude Platform on AWS is also allowed to close it, because the response ends the case. Safety Cases come from the API for reviewing messages that automated safety monitoring flagged. This power spans every workspace and region in the organization and cannot be trimmed to a subset, so it should go only to principals trusted with the full set of cases. The request is `POST /v1/compliance/review/cases/{id}/respond`, authorized in AWS IAM by `RespondToAccountComplianceReviewCase`.